Mei runs the internal server for a public library's catalogue assistant. Her tools have terse identifiers and no explanation, so she has been emailing client developers a paragraph about each one to paste into their prompts. The Model Context Protocol (MCP) has a field for this text. In the 2026-07-28 schema, a `Tool` (the definition of an action a client can call) accepts an optional `description`, a human-readable string about the tool. Clients can use it to improve the language model's understanding of the tools available, so it works like a "hint" to the model. Mei moves each explanation into the definition:

```json
{
  "name": "find_resource",
  "description": "Find a resource by ID or name",
  "inputSchema": {
    "type": "object",
    "properties": {
      "id": { "type": "string" },
      "name": { "type": "string" }
    }
  }
}
```

The text now reaches clients with the tool itself in the `tools/list` result.